Lena handles billing for a family print shop and sends every late customer the same template. It sounds harsh to loyal clients who slipped once and too soft for the ones who are always behind.

The /plan-payroll workflow in the Claude for Small Business plugin writes reminders that differ by customer. After the cash forecast, Claude ranks the overdue invoices, scores each customer on how they have paid before, and drafts a reminder calibrated to that history: friendly for someone who pays on time, firmer for a repeat late payer. Lena reads each draft, changes what she wants, approves it, and tells Claude which reminders to send. Adding "Show me the drafts before anything sends" to her prompt states that expectation. Because some permission settings let Claude go ahead without asking, she should also set it to ask first.